A travel-booking startup pushes fresh instructions to its itinerary agent whenever a customer changes their trip dates. After the team pointed the code at a different agent with another model, those mid-chat updates began failing with `model_does_not_support_mid_conversation_system`.

This is a validation error from Claude Managed Agents (beta). The updates are `system.message` events, which append system-level context to an existing session:

```python
client.beta.sessions.events.send(
    session.id,
    events=[
        {
            "type": "system.message",
            "content": [{"type": "text", "text": "The trip now ends on Sunday."}],
        },
    ],
)
```

When the agent's primary model does not support mid-conversation system injection, the API rejects this Python SDK call's event with that error. The cause is the model, so the team should use an agent whose primary model supports the feature. The Managed Agents row under "Availability of mid-conversation system messages" shows whether a given model does.